**A different compaction point for each model**

Viktor, a freelance web developer, switches between models in Claude Code. Each time he does, he edits `autoCompactWindow` in his settings by hand, because he wants each model to compact the conversation at a different size.

Claude Code can remember a size per model. The `/autocompact` command saves an auto-compact window, meaning how full the context gets before automatic compaction, for the current model under the `modelSettings` key. For that model, the saved value takes precedence over `autoCompactWindow` in the same file. This also explains why later edits to `autoCompactWindow` in that file don't change that model's window.

In a terminal session there is a second route. Viktor runs `/config` and picks a size in the **Auto-compact window** row, and Claude Code saves the choice for the current model under `modelSettings`. That row requires Claude Code v2.1.334 or later.